**Finding the plugin for gnomAD, cBioPortal or JASPAR**

A question that needs gnomAD, GWAS Catalog, FinnGen, ClinGen, or BioBank Japan points to the Human genetics plugin in Claude Science. When the resources wanted are CIViC and cBioPortal, alongside PubMed and ClinicalTrials.gov, the plugin that groups them is Cancer genomics. For UniBind, UCSC Genome Browser, Rfam, or JASPAR, choose Gene regulation. Each of these is a life sciences plugin used within Claude.